**Our old bootstrap script for a self-managed Kubernetes cluster deploys the workload identity webhook manually. We're moving to AKS for our Claude API workers. Keep that step?**

Drop it. On Azure Kubernetes Service (AKS), enabling workload identity installs the `azure-workload-identity` mutating webhook for you. Manual deployment is only for clusters that are not AKS. Replace the step with two flags on `az aks update`:

```bash
az aks update \
  --resource-group <RESOURCE_GROUP> \
  --name <CLUSTER_NAME> \
  --enable-oidc-issuer \
  --enable-workload-identity
```

`--enable-oidc-issuer` turns on the cluster's OIDC issuer, which signs the service account tokens projected into pods. `--enable-workload-identity` enables workload identity on the cluster. Together they prepare it for Entra Workload Identity, the route by which pods obtain Microsoft Entra tokens and exchange them for Claude API access tokens through Workload Identity Federation.